The Tier column in Organization settings > Members shows each member's seat type, such as Standard or Premium, on Claude Team and Enterprise plans. Only Admins and above can see it. A member who doesn't hold the Admin, Owner, or Primary Owner role can't view their own seat type in Claude and needs to ask an Owner or Admin in the organization to confirm it.